A workload that authenticates to Claude Platform from the command line through Workload Identity Federation has to identify its federation rule, organization, service account and identity token file. Exporting the federation environment variables is one way to do so, since the `ant` CLI reads them just as the SDK does. To state the values on the command itself, use the matching `ant` flags, which are `--federation-rule`, `--organization-id`, `--service-account-id` and `--identity-token-file`.